A market-research assistant on Claude Fable 5.2 reads web pages through a tool. Its backend steers the model by writing instructions into user turns between `<system-reminder>` tags. During review, someone points out that a fetched page could contain the very same tags.

The concern is valid. Text inside user or tool content can be forged by anything that writes to user-visible input. The Claude API offers a prompt-injection-safe replacement: a `role: "system"` message appended to `messages[]`, which is the operator channel and cannot be spoofed.

```json
{"role": "system", "content": "Limit the comparison to the three brands the analyst selected."}
```

Switching costs nothing in prompt caching terms, because both approaches have the same caching profile; security is the difference. Claude Fable 5.2 supports these mid-conversation system messages with no beta header, subject to platform availability. The tag pattern remains the fallback where they are unsupported.